On Friday afternoon, a marketing coordinator at a small brokerage still owes one of the agents three things for a condo going on the market: a video, the paragraph of text that describes the property, and something to post on social media. He wonders whether one tool can cover the writing along with the video.

The Just Listed plugin for Claude covers both. Its main job is making a real estate listing video from photos and clips inside Claude, and it also writes the listing description and social posts. For the coordinator, that means the written pieces and the video can come from the same plugin. Just Listed appears in the Claude marketplace, where its listing has an "Add to Claude" link. He should also expect the small "Made with Just Listed" tag, which every one of its videos carries.